**`"ref": "refs/heads/main"` needs `"event_name": "push"` beside it**

The `ref` claim limits a GitHub Actions workload identity federation rule in the Claude Admin API to the main branch, but it is not enough alone: outsiders can start some events other than pushes on main. Pairing it with `event_name` closes off those events. This is the `claims` entry of the rule's `match` argument in Python:

```python
"claims": {"repository_id": "<repo-id>", "repository_owner_id": "<owner-id>",
           "ref": "refs/heads/main", "event_name": "push"}
```

Even so, every job triggered by a push to main satisfies the rule. Protect the main branch.